An Enterprise Admin API key with the `read:academy` scope lets anyone who holds it read the email addresses and Claude Academy course records of a Claude Enterprise organization's members. Store it in a secrets manager for that reason. Anthropic's samples for the Claude Academy enrollments endpoint read the key from the `ANTHROPIC_API_KEY` environment variable, and the Python sample creates its client with no arguments:

```python
client = anthropic.Anthropic()
```

Calling the endpoint through an SDK or the `ant` CLI requires the latest version of that tool.